**I listed a project's attachments through the Compliance API and got back some `project_file` entries. I assumed the download route under `/chats/files/` was only for files in chats, so where do I fetch these from?**

That route covers them too. Although the path contains `chats`, the Claude Compliance API's "Download file content" endpoint is also the one to use for any `project_file` that a project's attachments endpoint returns. Take the `project_file` id and pass it as the `claude_file_id` path parameter:

```
GET /v1/compliance/apps/chats/files/{claude_file_id}/content
```

The response is the file's binary content, the same as it would be for a file referenced in a chat message.